The download link for a Claude data export is delivered by email once the export has been processed. It goes to the address associated with the Claude account, and there may be a small delay while the export is being generated. Having the link is not enough to get the data: the user must be signed in to that account in order to download with it.